An engineering manager asks what stops an autonomous coder from simply declaring that its tests passed. In Anthropic's Long-Horizon Coding Agent Demo (anthropics/riv2025-long-horizon-coding-agent-demo, archived), ONBOARDING.md says that the agent cannot self-report passing tests.

The function `_validate_test_result_modification()` in `src/security.py` enforces an order:

1. The agent runs the test runner first, either Playwright or `backend-verify.cjs`.
2. The runner writes artifacts to `screenshots/`.
3. The agent must `Read` those files, which `track_screenshot_read()` tracks.
4. Only then can it use the Edit tool to mark the test as passing in `tests.json`.

If the agent tries to mark a test passing without reading the screenshot, the hook returns a deny response with an explanation. The manager should also weigh the README's advice to review the test-verification gates against one's own threat model before deploying to any account that holds real workloads or data.